**I deleted the Claude app from my phone. How do I unsubscribe now?**

*I subscribed to Claude Pro in the mobile app, then removed the app. Do I need to reinstall it to cancel?*

Reinstalling isn't necessary, because you can unsubscribe from a Pro, Max, or Ultra plan through the app store's own instructions. If you subscribed via Claude for iOS, follow Apple's App Store resource "If you want to cancel a subscription from Apple" (support.apple.com/en-us/118428). If you subscribed via Claude for Android, follow the Play Store resource "Cancel, pause, or change a subscription on Google Play" on support.google.com. On either platform, cancel at least 24 hours before your next billing date to avoid a charge for the next period.